Adding someone to a Workspace as an admin from a shell takes one curl command against the Claude API. The URL holds the Workspace's ID, the JSON body pairs a `user_id` with the role `workspace_admin`, and three headers supply the content type, `anthropic-version` and a Bearer API key:

```bash
curl https://api.anthropic.com/v1/organizations/workspaces/$WORKSPACE_ID/members -H 'Content-Type: application/json' -H 'anthropic-version: 2026-10-21' -H "Authorization: Bearer $ANTHROPIC_API_KEY" -d '{"user_id": "user_01WxYzAbCdEfGhJkMnPqRsTu", "workspace_role": "workspace_admin"}'
```

The endpoint this command reaches is Create Workspace Member.